**`create_skill` in the custom Skills notebook**

`create_skill` is a Python helper belonging to the Claude Cookbook notebook "Building custom Skills for Claude" (October 15, 2025); it is the notebook's own function, not an Anthropic SDK method. It takes an `Anthropic` client, a skill folder path as a string, and a display name, then uploads the folder as a custom skill. The result has a `success` flag. A successful upload includes `skill_id` and `latest_version_id`, and a failed one includes `error`. Later message requests refer to the skill by `skill_id`.

```python
# modeling_skill_path: Path to the skill folder
result = create_skill(client, str(modeling_skill_path), "Financial Modeling Suite")
if result["success"]:
    modeling_skill_id = result["skill_id"]
else:
    print(result["error"])
```